**Is there a way to work with my AfterShip shipments and returns from inside Claude?**

Yes. AfterShip Post-Purchase is a plugin listed in the Claude marketplace for that purpose. You connect your AfterShip data, and Claude can then handle shipment and returns operations through conversation. The listing's tagline is "Track shipments and returns with AfterShip context." In practice, you type what you want to know or do about a shipment or a return, and Claude works from your connected AfterShip data. The plugin covers looking things up, such as the delivery status of a shipment, and it also covers taking actions, which Claude carries out with your confirmation.